# Worked example: moving a coding agent from Claude Fable 5 to Claude Fable 5.1

A team runs a tool-using coding agent on Claude Fable 5 through the Messages API and wants its successor, released September 1, 2026.

**The model.** They set the model to `claude-fable-5-1`. Base pricing stays at $10 / $50 USD per MTok. Claude Fable 5.1 provides a 1M token context window by default, 128k max output tokens, and always-on adaptive thinking. Claude Mythos 5.1 (`claude-mythos-5-1`) shares these specifications but is for Project Glasswing participants.

**Tool choice.** On Claude Fable 5.1 and Claude Mythos 5.1, `tool_choice` types `any` and `tool` return a 400 error, while `auto` and `none` are unchanged. The team edits the request:

```diff
- "tool_choice": {"type": "any"}
+ "tool_choice": {"type": "auto"}
```

Their tools still need inputs that match a schema, so they adopt strict tool use. Structured outputs is the other way to get that guarantee.

**The status line.** Users watch the agent work through many tool calls. The team sends the `thinking-display-updates-2026-08-18` beta header and sets `thinking.display` to its third value, `"updates"`. Reasoning comes back with an empty `thinking` field, the same as under `"omitted"`, but the short progress updates that Claude Fable 5.1 writes between tool calls come back as text. At most one `thinking` block precedes a tool call. Claude Fable 5 and Claude Mythos 5.1 write these updates too.

**Rollback.** The plan was to move a live conversation back to Claude Fable 5 if problems appeared. Thinking blocks from Claude Fable 5.1 and Claude Mythos 5.1 carry across turns only for the producing model or a newer one, so the API would drop them on replay to the earlier model. The team applies rollback to new conversations only.